A property-management firm has chosen Claude Platform on AWS for a tool that drafts replies to tenant maintenance requests. Its developer starts writing a custom HTTP wrapper, then stops to ask whether Anthropic's SDKs already have a client for this platform.

They do: Claude Platform on AWS is accessed with the `AnthropicAWS` client. It is distinct from `AnthropicBedrockMantle` and `AnthropicBedrock`, which serve the Amazon Bedrock integrations.

Setting it up involves five topics. Authentication involves SigV4. A credential precedence order settles which credentials take priority over others. Short-term API keys are part of the setup picture as well. There is a `workspace_id`, and there are region requirements. The Claude Platform on AWS documentation on platform.claude.com details each one and shows `AnthropicAWS` per language, so the developer can replace the wrapper with that client and work through the five in turn.